**Code review: building the retry body after a refusal**

This plain Python helper works on JSON dictionaries for the beta Messages API (`POST /v1/messages`). It attaches `fallback_credit_token`, the code in a refusal's `stop_details` that refunds the cache-miss cost of a retry on the fallback model.

```python
def build_retry(body, response):
    details = response["stop_details"]
    retry = dict(body)
    retry["fallback_credit_token"] = details["fallback_credit_token"]
    return retry
```

**Comment 1: one of the two redemption forms is missing.** Resending the same body (`system`, `messages`, `tools` and other render-shaping fields) is valid. The other form adds one `assistant` message with the refusal's partial text and paired server-tool blocks, and the token authorizes it as a prefill continuation even on models that otherwise disallow prefill.

**Comment 2: read `fallback_has_prefill_claim`.** When it is `true`, use the appended form. Prepare `partial` from the response's `content` by stripping trailing whitespace from the final text block and omitting unpaired `tool_use` blocks:

```python
if details["fallback_has_prefill_claim"]:
    retry["messages"] = body["messages"] + [
        {"role": "assistant", "content": partial}
    ]
```

Should that request come back as a 400 despite the flag, the caller should resend the original body with the token.

**Comment 3: requests with server tools can fail as written.** A token minted mid-server-tool-loop, with continuable partial content, may only be redeemed through the appended message. Catch the 400 that says the token must be redeemed by continuing the partial response, and switch to that form.

**Comment 4: check where the retry is sent.** Both forms must come from the workspace and platform of the refused request, or the API returns a 400. A duplicate send for an already-warm prefix is permitted and brings no extra credit.